# The `/source` command in the private-equity plugin of anthropics/financial-services

Anthropic's GitHub repository anthropics/financial-services, titled Claude for Financial Services, includes vertical plugins, which are bundles of skills, slash commands and data connectors grouped by financial-services vertical. The private-equity plugin contains a slash command for sourcing deals, `/source`, defined in `plugins/vertical-plugins/private-equity/commands/source.md`. The complete file is short:

```markdown
---
description: Source deals — discover companies and draft founder outreach
argument-hint: "[sector or criteria, e.g. 'industrial services in Texas $10-50M']"
---

Load the `deal-sourcing` skill and run the sourcing pipeline: discover target companies, check CRM for existing relationships, and draft personalized founder outreach emails.

If criteria are provided, use them. Otherwise ask the user for sector, size, geography, and deal parameters.
```

The header above the instructions has two fields. The `description` field states the command's purpose, and the `argument-hint` field shows that the expected argument is a sector or a set of criteria.

The body of the file gives Claude its instructions. Claude is told to load the `deal-sourcing` skill and then work through a pipeline of three steps: finding target companies, checking the customer relationship management system (CRM) for relationships that already exist, and drafting outreach emails personalized to founders.

The last paragraph handles input. Criteria supplied with the command are to be used. When none are supplied, Claude is to ask the user about four things: sector, size, geography, and deal parameters.

The repository's README states that nothing in it constitutes investment, legal, tax, or accounting advice, and that its agents draft analyst work product for review by a qualified professional.